A design document for a 3D-printing shop's quoting agent makes two assumptions. The program that runs the agent's sandbox on the shop's server will read an environment key from its configuration, and the agent will remember each repeat customer's material preferences in a memory store. The target platform is Claude Models on Google Cloud (Anthropic managed).

Both assumptions fail there. That program is the worker of a self-hosted sandbox, a beta feature on this platform, and it authenticates with Google Cloud credentials in place of an environment key. Sessions run by the worker can't use memory stores, so customer preferences need another home in the design.

The worker is also custom code written against the Environments Work endpoints, because `ant beta:worker` and the SDK worker helpers aren't supported on the platform.